**Q: I took the Claude Compliance API for a read-only event log. Can it fetch actual conversations, or remove them? I have an Admin API key.**

It does both, but not with that key. The Compliance API can read chat content, files, and project attachments, and it can delete chats, files, and projects on demand. These operations require a Compliance Access Key carrying the relevant scope. An Admin API key with the `read:compliance_activities` scope can query the Activity Feed of organization events, but it doesn't meet the requirement for content. The chat, file, and project endpoints serve Claude Enterprise data only, and they return claude.ai chats, files, and projects.